**`"oversized_image": "error"` and the server-side fallback beta**

`"oversized_image": "error"`, set in the `transformations` field of an image block, carries a firm guarantee in the Claude Messages API: the image never arrives at a model in resized form. This holds in every mode of the server-side fallback beta. It also covers the case where the API cannot work out how large the image is. Such an image is rejected, and the error says that its source dimensions could not be determined, which differs from the message about downsizing.